**What is the "analyzing-financial-statements" skill that I saw mentioned alongside the Claude cookbooks?**

It is a custom skill in Anthropic's claude-cookbooks repository on GitHub, defined in the file `skills/custom_skills/analyzing-financial-statements/SKILL.md`. Skills, in the cookbook's terms, are organized packages of instructions, executable code and resources that give Claude specialized capabilities for specific tasks. This one carries the title "Financial Ratio Calculator Skill". Its job is to take financial statement data and calculate key financial ratios and metrics from it for investment analysis. The analysis is meant for evaluating four things about a company: its performance, its profitability, its liquidity and its valuation.